Connecting a new plant system to the Claude for Manufacturing plugin is not supposed to force changes in the skills downstream of it. The plugin achieves this with a single mapping target: the consolidated dataset schema from the `data-consolidate` skill, defined in `shared/contracts/consolidated-dataset.md`. Data reached by any route, from an MCP server to a scheduled export, is fitted to that schema. The skill that performs this mapping for systems without a vendor MCP is `custom-connector`.